Claude Code shortened specific engineering tasks at Smartsheet, according to the Smartsheet case study. Code documentation that previously took two weeks took four hours. The engineering team also built an AWS cost management analysis tool in 30 minutes, and that tool was projected to save hundreds of thousands of dollars annually. The savings figure was a projection rather than a measured result.